A warehouse supervisor who dislikes memorizing commands wonders whether the Operations plugin from anthropics/knowledge-work-plugins contributes anything when he just describes a problem, such as a slow picking line or an unreliable pallet supplier. It can, through its skills. A skill in this plugin is domain knowledge that Claude uses automatically when it is relevant, unlike a slash command, which is an explicit workflow the user invokes.

The plugin includes six skills: `vendor-management`, `process-optimization`, `change-management`, `risk-assessment`, `compliance-tracking` and `resource-planning`. The slow picking line matches the subject of `process-optimization`, which deals with bottlenecks, waste and workflows. The supplier question matches `vendor-management`, which deals with contracts, performance and risk. Like the plugin's commands, every one of the six skills works without any integrations.